Members of a Claude Enterprise organization may find that the model shown in their picker has been swapped for another, and that fresh conversations in chat, Cowork, Claude Code, Claude for Office, Claude Design, and Claude Science open on it. That happens when an admin sets or updates the default model. If one of those products starts on Anthropic's recommended model instead, the reason can be that the admin's selected model isn't offered in that product, since model availability varies from product to product.